**Checklist for staying on Claude Opus 4.8 without fast mode?**

*We decided not to migrate yet. What needs auditing?*

Fast mode for Claude Opus 4.8 was removed on November 30, 2026, while the model remained available. Look in three places:

1. **Direct requests.** Calls to `claude-opus-4-8` with `speed: "fast"` started returning an error, so remove `speed` from them.
2. **Claude Managed Agents.** Update every agent that sets `speed: "fast"` on Claude Opus 4.8, sending a `model` object that omits `speed` and repeats the settings you want to keep.
3. **Fallbacks.** If fast mode requests can fall back to Claude Opus 4.8, through server-side fallback or the SDK middleware, check that model's fallback entry. "Fallback with fast mode" in the documentation says what to set for `speed` in each case.